**What's the smallest config that turns on automatic summarizing of long Claude conversations?**

*First week with the API, and I'd rather not tune anything yet.*

One field is enough. The feature is threshold compaction in the Claude Messages API, in beta behind the header `compact-2026-01-12`. The only required parameter of the edit is `type`, which must be the string `"compact_20260112"`:

```python
context_management={"edits": [{"type": "compact_20260112"}]}
```

Three optional parameters fall back to defaults when omitted. `trigger` starts compaction at 150,000 input tokens. `pause_after_compaction` is `false`, so the response continues after the summary. `instructions` is `null`, which means the model's default summarization prompt is used. You can add any of them later to the same edit object.